Two founders of a farm-equipment startup are raising money, and their slides have grown messy. The story jumps around, and the last slide never says exactly what they want from investors. They would prefer to repair what they have. The pitch-deck-story skill, included in the Presentations & Slides Design - Automations.app plugin on the Claude marketplace, fits this case because its listing says that it can build or revise investor pitch decks. According to the listing, the decks have a coherent proposition, evidence, market, business model, milestones and a precise ask. The coherent proposition speaks to the founders' scattered story, and the precise ask, meaning an exact request to investors, speaks to their vague ending. They can get the skill by choosing "Add to Claude" on the plugin's marketplace page.